`tunnel_id` is the only required argument of `anthropic_beta_tunnel_certificates`, the data source in the Anthropic Terraform provider (public beta) that lists a tunnel's certificates. It is a string holding the ID of the tunnel, and tunnel IDs have the form `tnl_...`. The remaining arguments, `betas`, `include_archived` and `max_items`, are all optional, so a block that sets nothing else is complete.

```hcl
data "anthropic_beta_tunnel_certificates" "example" {
  tunnel_id = "tnl_..."
}
```